**`response` in `AskUserQuestion` output**

`response` is an optional string in the output of Claude Code's built-in `AskUserQuestion` tool, read in the Python Agent SDK from `UserMessage.tool_use_result`. It contains a freeform reply that the user typed instead of answering the questions. Setting it changes what Claude gets back: the answer list is replaced by text of the form "The user responded: ...".

```python
"response": str | None  # freeform reply typed instead of answering
```